**What's the sensible default kickoff for a job that builds a dataset?**

*Every Monday my Claude Managed Agents deployment should produce one dataset. I thought outcomes were only for sessions I start by hand, so I planned on a normal prompt.*

Outcomes apply to scheduled runs too, and the default matches sessions. When a run's job is one deliverable, such as your dataset, a weekly report or a compliance scan's findings file, put `user.define_outcome` in the deployment's `initial_events` (the events that start each run), along with a drafted starter rubric. A `user.message` is the choice when the run is conversational or has no checkable output. Your Monday job yields one checkable artifact, so use the outcome. Scheduled deployments are in beta under the `managed-agents-2026-04-01` header.